**We changed how we serialize browser results last week. New sessions work, but stored ones get rejected on the next message. Why?**

The stored history probably still contains blocks in a shape the API doesn't accept. For the browser use tool (`browser_toolset_20260801`), the Claude API checks the toolset entry in `tools` plus every member `tool_use` and `tool_result` block anywhere in the conversation. Members are the individual browser tools, such as `navigate` and `screenshot`. One malformed result from many turns ago is enough to produce an `invalid_request_error`, and it happens before Claude runs.

Go through the saved messages and look for results missing `"toolset_name": "browser"`, member calls with no matching result, unsupported content block types, and `browser_state` blocks (your tab reports) that break a rule. Repair those, then resend.